**"Analytics API key" vs. "Enterprise Admin API key" on Claude Enterprise: different things?**

One is a special case of the other. An Enterprise Admin API key is the credential that a program uses with a Claude Enterprise organization's management and reporting APIs, and its scopes decide what it reaches. If `read:analytics` is the key's single scope, the key is also called an Analytics API key.

Get access to the Claude Enterprise Analytics API before you create a key with `read:analytics`; that access is a prerequisite. Check who will do the creating as well. A primary owner can select any scope, while an organization owner can select only Compliance API scopes, so in claude.ai this key is a job for the primary owner.